The `onVirtualSpeaker...` callbacks listed in `IZoomVideoSDKDelegate`, the session event interface of the Zoom Video SDK for Linux, follow the same pattern as its raw audio callbacks: one for mixed audio, one for one-way audio and one for shared audio. All three take an `AudioRawData*` (the PCM audio data handler), and the one-way version adds an `IZoomVideoSDKUser*`. The partner-built Zoom plugin's API reference in anthropics/knowledge-work-plugins declares them this way:

```cpp
// Virtual Speaker
virtual void onVirtualSpeakerMixedAudioReceived(AudioRawData* data_) = 0;
virtual void onVirtualSpeakerOneWayAudioReceived(AudioRawData* data_,
                                                IZoomVideoSDKUser* pUser) = 0;
virtual void onVirtualSpeakerSharedAudioReceived(AudioRawData* data_) = 0;
```